`/claude-for-msft-365-install:update-user-attrs` is a slash command in the `claude-for-msft-365-install` plugin, which lives in the anthropics/financial-services GitHub repository. It sets per-user configuration for the Claude Office add-in, such as tokens and region overrides. It does this by writing Azure AD extension attributes, which are extra named values stored on individual user accounts, and the add-in picks those values up when the user signs in.